# Troubleshooting effort levels in Claude Code

Effort is the Claude Code level that signals how many resources the model should spend on a task. The symptoms below can appear whichever model is selected.

**Symptom: Claude hands back half-finished work.**
The effort level is probably too low, meaning that the request was more complex than the effort allowed for. You can find where the work stopped and prompt again, but that can cost more in the end than running at a suitable level from the start. Raise effort by one level and rerun.

**Symptom: replies are slow, token use is high, and Claude takes on jobs you never assigned.**
This pattern points to effort that is too high. Overthinking and extra tasks may not appear on every prompt, so look across several runs. Check whether an earlier `/effort` choice is still active, since such a level persists into the next session. To return to the model default, run:

```text
/effort auto
```

**Symptom: max effort was gone in the next session.**
This is intended. Max uses so many resources that Claude Code limits it to one session, which prevents leaving it on by accident. The exception is setting it through the environment variable:

```bash
export CLAUDE_CODE_EFFORT_LEVEL=max
```

**Symptom: a level is missing from the `/effort` picker, or Claude Code says it is running at a lower level than requested.**
On Enterprise plans, an admin can set a maximum effort level per model. Anything above that cap is hidden from the picker. If you request a higher level with `/effort` or `--effort`, Claude Code runs at the cap and tells you so. The cap applies regardless of which method set the level.